# Worked example: diagnosing failures from an MCP Inspector load test

Suppose an MCP Inspector load test makes 1,000 calls to a tool, and part of its JSON summary reads:

```json
{
  "requests": 1000,
  "ok": 700,
  "toolErrors": 280,
  "errors": 20,
  "errorRate": 0.3
}
```

**Step 1: confirm the error rate.** `errorRate` covers both failure counts over `requests`, rounded to four places: (280 + 20) / 1000 = 0.3.

**Step 2: separate the kinds of failure.** The 280 `toolErrors` are results marked `isError: true`, so the tool ran and reported a failure itself. The 20 `errors` never produced a result; protocol errors, request timeouts and dropped connections land in that count.

**Step 3: find the message list for each kind.** Thrown messages are grouped by frequency in `errorMessages`, in entries such as `{ "message": "Request timed out", "count": 20 }`. For `isError` results, the equivalent list is `toolErrorMessages`, built from the first text block of each result and cut to 200 characters. If all 280 results said `rate limited`, that list shows it directly. Both lists keep the first ten distinct messages and count any further ones under `(other)`, so a tool whose failure text differs on every call leaves most of its failures in that bucket.

**Step 4: pick the right rate.** All 1,000 calls completed, so all of them count toward `throughput`, the number of completed calls per second. Only the 700 successes count toward `okThroughput`. With 30% of calls failing, `throughput` overstates the useful work, and `okThroughput` is the figure that describes how many good results the server delivered each second.